**Q: A contractor's report lists "TTFT" for our Claude API chatbot and defines it as when the answer shows up. Did they get the term wrong?**

They used one of two common meanings. Many people say "TTFT" for the first output that follows Claude's thinking. Anthropic's latency optimization guide calls that measure time to first visible output and keeps TTFT, time to first token, for the first token of any kind, thinking included.

The distinction matters because the two can be many seconds apart when the model thinks first. To learn which one the report really contains, look at the timing code or the logs and see which event stops the clock.